A board-game publisher runs a rules assistant in Ruby on the Claude API. The same process also pre-writes hint cards in a background loop, and those calls crowd out the player questions that the developer wants to inspect. Her workaround is to filter the unwanted records out by hand.

The Anthropic Ruby SDK makes this a per-client choice. OpenTelemetry tracing, which records operations as spans, is configured through the `open_telemetry:` argument of `Anthropic::Client.new`. A hash configures tracing, `false` turns it off, and both kinds of client can exist in one application:

```ruby
client = Anthropic::Client.new(open_telemetry: {tracer_provider: OpenTelemetry.tracer_provider, traces: {content_mode: :content}})
quiet_client = Anthropic::Client.new(open_telemetry: false)
```

She sends player questions through `client` and hint-card generation through `quiet_client`. The tracer provider has to be registered before the first call that should be traced.